Hikers text a Java service for trail suggestions, and its author wants to experiment with an early-access Claude capability. She knows the header value that unlocks it but can't tell which client call should carry it.

Two pieces work together in the Anthropic Java SDK. The client's `beta()` method leads to most beta features of the Claude API (most, not all), so the call becomes `client.beta().messages().create(...)`. The individual feature is then enabled by its beta header, handed to `.addBeta()` on the parameter builder. With context editing as the example feature:

```java
import com.anthropic.models.beta.messages.BetaMessage;
import com.anthropic.models.beta.messages.MessageCreateParams;

BetaMessage message = client.beta().messages().create(
    MessageCreateParams.builder()
        .model(Model.CLAUDE_OPUS_5_6)
        .maxTokens(1024L)
        .addBeta(AnthropicBeta.CONTEXT_MANAGEMENT_2025_06_27)
        .addUserMessage("Suggest a shaded two-hour loop near the lake.")
        .build());
```

For a different beta feature, she swaps in that feature's header and keeps the same call path.